**When outreach-composer finishes drafting a sequence, what do I actually get to look at before it goes anywhere?**

You see the whole sequence first. The outreach-composer skill in Anthropic's small-business plugin tells Claude to show the full sequence before anything is queued, using the layout in `reference/output_template.md`. Message one appears in full. The later messages are shown as subject lines, each with the angle it takes. The skill gives a reason for that split: owners want to read the first message closely and skim the shape of the rest. With a four-message cold sequence, for example, you would read one complete email and three subject lines with their angles.